Ten specialized skills carry a Falcon Foundry app through its whole lifecycle, from the first scaffolding to deployment and end-to-end testing. Reference implementations come with every skill, and they are taken from the sample apps that CrowdStrike publishes as open source. These skills make up the CrowdStrike Falcon Foundry plugin for Claude.